**Decision guide: setting the safety flag in the breakdown-diagnosis skill**

The breakdown-diagnosis skill, part of the Claude for Manufacturing plugin, ranks likely causes when a machine fails. It records safety in two fields, `safety_flagged` and `safety_reason`, and gives Claude these rules for filling them.

**Does the evidence show any of the six triggers?**

1. A seized or locked rotating part: spindle, chuck, bar feeder, conveyor.
2. A defeated, bypassed or failed guard or interlock.
3. Stored energy: springs, counterweights, a part under load, a raised axis.
4. Hydraulic or pneumatic pressure that has to be bled before work.
5. An electrical fault: a trip, a burnt smell, exposed or damaged wiring.
6. A fault that was cleared by restarting rather than fixed, and is now repeating.

**If yes,** set `safety_flagged: true` and write the trigger and its evidence in `safety_reason`.

**If no,** the flag is false and `safety_reason` reads "none of the safety triggers shown".

**If the diagnosis is uncertain,** that is never a reason to leave the flag off, because an uncertain stored-energy hazard is a safety implication. The opposite error is also ruled out: the flag is never set on a feeling.

**Where does a safety implication go?** It is surfaced first, ahead of any diagnosis. The skill calls this a done-when condition and its one non-negotiable ordering rule, reasoning that a technician who is reading a ranked list of causes is already reaching for tools.

**What appears in every case?** Flagged or not, the diagnosis opens with: "Follow your plant's lockout procedure before anyone works on this machine. This is not a safety assessment." No step that sends anyone to the machine may sit above that line.